**How do I add my team's instructions to every session from a wrapper script without losing the prompt Anthropic sends? Self-hosted Claude Code runner, v2.1.283.**

On Claude Code v2.1.283 or later, keep the prompt file flags in `"$@"` untouched and pass only your own text as `--append-system-prompt`:

```bash
exec "$CLAUDE_RUNNER_CLAUDE_BIN" "$@" --append-system-prompt "$(cat /opt/team-instructions.md)"
```

Claude Code uses both: the prompt from Anthropic's control plane comes first, then your text. `CLAUDE_RUNNER_CLAUDE_BIN` is the runner's own Claude Code binary, and the file flags carry the paths of the prompt files the runner wrote.

Your text still travels as one argument. On Linux, if it reaches 128 KB, move it to the runner image's `CLAUDE.md`. Self-hosted environments are in public beta on Team and Enterprise plans.